**Gateway uses Claude-style requests but its own model names. What `format` value?**

Use `anthropic-messages`. On a self-hosted Claude Managed Agents server, set `inference.provider` to `gateway`, then match `inference.gateway.format` to the requests that your gateway accepts:

| The gateway accepts | `inference.gateway.format` |
| --- | --- |
| Claude API requests, but with short-lived tokens, a credential in another header, or its own model IDs | `anthropic-messages` |
| Amazon Bedrock's InvokeModel format | `bedrock-invoke` |
| The `rawPredict` format of Claude Models on Google Cloud (Google managed) | `vertex-raw-predict` |

Custom model names put you in the first row. A gateway that takes Claude API requests with one long-lived credential and has none of those differences doesn't need the `gateway` provider. For that case, keep the default provider and set `ANTHROPIC_BASE_URL` and the gateway's credential.